A property-management firm has a tenant help assistant that resends a long building handbook with every question. The lead developer wants the repeated text reused between calls, and she asks whether that takes a rewrite of the request or a single line.

Claude API prompt caching supports both levels of effort. The automatic way, which is the recommended one, is a single `cache_control` field at the top level of the `client.messages.create` request. The manual way attaches `cache_control` to individual content blocks and is meant for fine-grained control. In the TypeScript SDK she can begin with the automatic form:

```typescript
const response = await client.messages.create({
  model: "claude-opus-5-6",
  max_tokens: 16000,
  cache_control: { type: "ephemeral" },
  system: buildingHandbook,
  messages: [{ role: "user", content: "When is bulk trash collected?" }],
});
```

If she later needs to choose exactly which block is marked, she moves the field onto that block. Caching is a prefix match, so any byte changed in the prefix invalidates everything after it.